The sandboxes component of anthropics/anthropic-cli, in its 0.1.0 release of 2026-11-06, published four artifacts to Google Artifact Registry. Three of them were images: the dispatcher image, the sandbox image and the sandbox source image. The fourth was the Helm chart. This component covers running Claude Managed Agents self-hosted sandboxes on Kubernetes, and Google Artifact Registry was the publishing destination for the images and the chart alike.